# Design note: a Cowork panel built on effective organization settings

This note describes an internal status panel for Cowork. Its data comes from the Compliance API endpoint `GET /v1/compliance/organizations/{organization_id}/settings`, which returns the settings in force for an organization.

**Availability takes two rows.** Cowork as a separate product is reported by `cowork_enabled`, the "Enable for your organization" admin setting for Cowork. Unified Chat and Cowork is reported by `chat_cowork_unified_enabled`. The panel places `efficient_mode_enabled` under the unified row, since it says whether efficient mode is on for unified Chat and Cowork.

**Autonomy also takes two rows.** With `cowork_auto_mode_enabled` ("Allow Auto mode"), members can let Claude approve its own actions after a safety check, in Cowork and in unified Chat and Cowork. With `cowork_act_without_asking_mode_enabled` ("Allow 'Skip all approvals' mode"), members can let Claude act without asking for approval in Cowork. A footnote records that in unified Chat and Cowork this second setting applies to scheduled tasks and the built-in browser.

**Artifacts and monitoring get one row each.** Live Artifacts are pages that Cowork saves on a member's computer, and `cowork_live_artifacts_enabled` says whether members can use and share them. The monitoring row reads "endpoint set", because `cowork_otlp_export_configured` reports whether an OpenTelemetry endpoint is set for Cowork monitoring.

**Chat code execution stays off the panel.** `code_execution_enabled` covers running code in the cloud and creating files in chats, while Cowork and Claude Code have their own settings. `code_execution_network_egress_enabled` would mislead here, because it describes network access for code that Claude runs in chats and is false when chat code execution is off, even if Cowork has network access.